**Q: We're setting up the Claude Code Base Action and run mostly on a cloud provider. What are our options for authenticating with Claude?**

Under its "Using Cloud Providers" heading, the action's README lists three methods:

1. The direct Anthropic API, which is the default and needs an API key or an OAuth token.
2. Amazon Bedrock, which requires OIDC authentication.
3. Google Vertex AI, which also requires OIDC authentication.

Bedrock and Vertex use OIDC exclusively. For the direct API, the inputs are `anthropic_api_key` or `claude_code_oauth_token`. The two cloud routes are turned on with `use_bedrock: "true"` or `use_vertex: "true"`, and both inputs default to `'false'`.